Conditional Access device and token-protection policies can be satisfied during gateway sign-in when Claude Desktop on 3P uses the OS Microsoft Entra broker: Company Portal on macOS, Web Account Manager on Windows. Linux is unsupported. The setup requires Microsoft Entra ID, an `issuer` of `https://login.microsoftonline.com/{tenant-id}/v2.0` inside `inferenceGatewayOidc`, and the addition of the redirect URIs for the Entra ID application registration. An administrator selects this flow with the `broker` value of `inferenceGatewayOidcAuthFlow`, which is deprecated yet still functional, with no end date.